**`thinking: {"type": "disabled"}` and its limits**

`thinking: {"type": "disabled"}` is the Claude Messages API setting that switches off thinking, the reasoning Claude does before it answers. The value has that effect only on models that accept it, so it is not a universal off switch.

```json
{"thinking": {"type": "disabled"}}
```

Thinking is on by default in the Messages API, which is why an explicit value is needed to stop it. In cases where thinking starts out off, setting the `thinking` parameter is what enables it.